Sketching a request builder for a sailing-route planner on `claude-opus-5-5`, a developer wants later turns to carry only the skipper's newest question. He lists the changes to the JSON body and is ready to call the design finished.

One item is missing from the list. The feature he needs is message threads, which keep a conversation on the server for a short time. Message threads are in beta, so a request that uses them must carry the required beta header value `message-threads-2026-08-12` alongside the `thread` parameter.

The first Messages API request sends the full conversation, `system`, `tools`, the header and:

```json
"thread": {"type": "create"}
```

Each later request sends the header, the new messages and the latest response `id`, leaving out `system` and `tools`:

```json
"thread": {"type": "continue", "previous_message_id": "<previous id>"}
```

The response is the usual message.